`phone:read:user` and `phone:update:user` are the granular OAuth scopes for a Zoom Phone user's profile. The Zoom plugin's `granular-scopes.md`, in Anthropic's knowledge-work-plugins repository, lists `phone:read:user`, `phone:read:user:admin` and `phone:read:user:master` for the "Get a user's profile" endpoint. For "Update a user's profile" it lists `phone:update:user`, `phone:update:user:admin` and `phone:update:user:master`. Both endpoints therefore have an unsuffixed scope in addition to the two suffixed ones.